Delete Version, one of eight operations in the Skills API on Claude Platform, takes away a single version of a skill. Its path has two placeholders, and the caller fills in both: `{id}` with the skill ID and `{version}` with the version to remove.

```
DELETE /v1/skills/{id}/versions/{version}
```

For the skill `skill_abc123`, the path becomes `/v1/skills/skill_abc123/versions/{version}`, with the chosen version in the last segment.